The snapshot date in a model ID, such as `20251001`, has a different separator in front of it on the two Google Cloud offerings. Claude Models on Google Cloud (Google managed) puts `@` there, while Claude Models on Google Cloud (Anthropic managed) puts a hyphen. The edit applies to models earlier than Claude 4.6.

- Google managed: `claude-haiku-4-5@20251001`
- Anthropic managed: `claude-haiku-4-5-20251001`